**I assumed my Admin API key would cover anything under `/v1/organizations`. Why can't I use it to remove a service account from a workspace?**

That assumption doesn't hold for this call. The Claude API's Delete Service Account Workspace Member endpoint (`DELETE /v1/organizations/workspaces/{workspace_id}/service_accounts/{service_account_id}`) does not accept Admin API keys. It requires an OAuth access token carrying the `org:admin` scope.

There are two ways to obtain such a token. One is to log in from the command line:

```bash
ant auth login --scope org:admin
```

The other is a workload identity federation (WIF) rule. Whichever route you use, send the resulting token in the `Authorization: Bearer` header of the delete request in place of the Admin API key.